**I computed a SHA-256 hex string of my PKCE verifier for Linked billing. Is that the right format for `code_challenge`?**

The hash is right, but the encoding isn't. The pushed authorization request for Linked billing (Claude Platform OAuth beta) carries a code challenge made from the verifier, the random secret that your back end keeps. In Python, take the raw SHA-256 digest bytes, encode them as URL-safe base64, and strip the trailing `=` characters:

```python
import base64
import hashlib

digest = hashlib.sha256(code_verifier.encode()).digest()

challenge_fields = {
    "code_challenge": base64.urlsafe_b64encode(digest).rstrip(b"=").decode(),
    "code_challenge_method": "S256",
}
```

Both fields go in the JSON body that you POST to `https://auth.claude.com/v1/oauth/par`. The verifier itself stays stored on your back end until the code exchange.